# How to allow null in a Claude structured outputs schema

Structured outputs on the Claude API constrain JSON outputs and strict tool inputs (`strict: true`) to a JSON Schema. OpenAPI's `nullable` isn't part of JSON Schema. Like a custom `x-order` and most other nonstandard keywords, it gets a 400 error that names the keyword. Some rules and limits differ on Claude 5.5 and earlier models.

## Step 1: Remove `nullable`

For generated schemas, nonstandard keywords can arrive through Pydantic's `json_schema_extra`, Zod's `.meta()`, ArkType's `.configure()`, or the schema of an MCP server that you pass on as a strict tool.

## Step 2: Use a type list for a plain field

```json
{ "type": ["string", "null"] }
```

## Step 3: Use `anyOf` when the field has `enum`, `const` or `allOf`

Put the existing schema in one branch and `{"type": "null"}` in the other:

```json
{
  "description": "Shipping speed, or null if none is stated",
  "anyOf": [
    { "type": "string", "enum": ["standard", "express"] },
    { "type": "null" }
  ]
}
```

The output matches `enum` and `const` values exactly. Keep those values to strings, numbers, booleans or nulls, because complex types in an enum are refused with a 400 error.

## Step 4: Check what sits next to `anyOf`

In the example, `type` appears only inside the branches. Placing `type` or `properties` in the same schema object as `anyOf` returns a 400 error, whereas annotations such as `title` and `description` are allowed there. Don't swap in `oneOf` for the union, because it returns a 400 error and `anyOf` is its replacement. The keyword `not` is rejected as well.